**Trust domain `prod.example.com`, node group `k8s-nodegroup`, namespace `my-namespace`, service account `my-service-account`. What ID goes in my Claude rule?**

Fill in your Idira Secure Workload Access (SWA) node group's template. With the Kubernetes default, `spiffe://<trust-domain>/<node-group>/ns/<namespace>/sa/<service-account>`, you get:

```text
spiffe://prod.example.com/k8s-nodegroup/ns/my-namespace/sa/my-service-account
```

That SPIFFE ID is what the Claude federation rule matches. Unix hosts have a different default: `spiffe://<trust-domain>/<node-group>/workload/<identifier>`.

Both are only defaults. A node group with a custom template, or IDs that contain a pod or container name, counts as a special case for Claude Workload Identity Federation, and you should review those cases before following the standard setup.